Elena administers a third-party deployment of Claude Desktop whose users reach an inference gateway through single sign-on. Her calendar held a reminder that the configuration value she used would stop working on October 7, 2026, and she had planned a rushed rewrite.

The value was `inferenceGatewayAuthScheme: "sso"`. Claude Desktop v2.26454.0 (2026-10-06) removed its end date for third-party deployments. In that release and later, if `inferenceCredentialKind` was not set, the app kept reading `sso` as `inferenceCredentialKind: "interactive"` after October 7, 2026.

Two conditions limit the relief. The reading applied only when `inferenceCredentialKind` was not set. Earlier releases still stopped accepting `sso` on that date. Elena's real task is therefore a version check: computers on v2.26454.0 or later can keep the value, while computers on an older release need updating if the configuration still relies on `sso`.